**Q: My dream is still `running`, but `outputs` already has a memory store ID. That means the result is ready, yes?**

Not yet. For a dream (the Claude API's beta job from `POST /v1/dreams` that reorganizes a memory store from past sessions, header `anthropic-beta: dreaming-2026-04-21`), the output store holds the complete result only once `status` is `completed`. An entry in `outputs` just tells you where the dream writes. It is a one-item array whose `memory_store_id` is a new store under the `create_new` output behavior, or the input store under `update_existing`. Your code should also handle an empty array: `outputs` is empty during `pending` and for a short time after `running` begins, and it can remain empty if the dream fails or is canceled before recording that store.